**How do I look up one specific federation rule in the Claude API? I have its ID and my Admin API key ready.**

The endpoint you want is Get Federation Rule, one of the Claude API's beta organization endpoints. It retrieves a single federation rule, meaning an authorization rule that binds an external OIDC identity to Anthropic, by that rule's ID:

```
GET /v1/organizations/federation_rules/{federation_rule_id}
```

Your Admin API key is the wrong credential, though. Get Federation Rule does not accept Admin API keys. It requires an OAuth access token that carries the `org:admin` scope. You can get such a token by running `ant auth login --scope org:admin`, or through a workload identity federation rule. Send the request with that token and the rule's `fdrl_...` ID in the path.